# Case study: a periodic model audit in Claude Enterprise

An operations admin at a company on Claude Enterprise reviews model usage on a regular schedule. Anthropic recommends this kind of audit: look at which models users actually select, and when usage is far from the organization's defaults, check whether the model guidance is landing.

She begins at claude.ai/analytics, reached from the user menu, because the Analytics page is the fastest way to read the organization. Alongside weekly active users, seat utilization and top connectors, it reports total spend month-, quarter- and year-to-date, spend by model, and the top 10 users by spend. Her company's chat default is Sonnet, yet Opus takes a larger share of spend than she expected. The product-specific views for chat, Claude Code, Cowork and Claude Design let her break activity down by surface, and the leaderboard tells her whom to ask.

She compares what people describe against Anthropic's suggested guidance:

- **Engineers doing coding and agentic work on Opus.** This matches the guidance, which assigns Opus to harder, complex multi-step problems and to cases where quality matters more than speed.
- **Marketers using Opus for routine writing and Q&A.** The guidance points such well-scoped everyday tasks, along with analysis, to Sonnet, described as fast and highly capable. Her message hadn't reached this group, so she resends it.
- **A support team summarizing large numbers of tickets and drafting first-pass emails.** This is high-volume, low-complexity work, where admins are advised to evaluate Claude Haiku because it can significantly reduce consumption. She schedules that evaluation before changing anything.